An hour into a live charity auction, the organizer changes the minimum bid increment. The developer of the auction assistant looks for a way to rewrite the running agent's core instructions and finds none. In Claude Managed Agents, the `system` field on the agent definition sets the top-level system prompt, and it stays fixed for the session's lifetime.

What can be done is adding to it. A `system.message` event, sent to `POST /v1/sessions/{id}/events`, appends privileged system-level context as a `role: "system"` turn. The original prompt is not replaced, so the new text sits alongside the old rule and is best phrased as a revision of it.

The primary model must be Claude Fable 5.2, 5.1 or 5, Claude Mythos 5.2, 5.1 or 5, Claude Opus 4.8 or later, Claude Sonnet 5.5 or later, or Claude Haiku 5.5. Claude Sonnet 5 is excluded.